Pre-registration is the Model Context Protocol (MCP) client registration mechanism for a client and server that already have a relationship. Under MCP revision `2026-07-28`, clients SHOULD support an option for static client credentials such as those a pre-registration flow supplies. One form is a hardcoded client ID, with client credentials if applicable, specifically for the MCP client to use with that authorization server. Another form is a UI where users enter those details after registering an OAuth client themselves, for example through a configuration interface hosted by the server.